# Troubleshooting: unexpected Claude for M365 requests at your model endpoint

**Applies to:** third-party platform deployments of Claude for M365, where the Office add-in calls your own Vertex AI, Bedrock, Azure, or gateway endpoint.

**Symptom: more requests than chat messages.** The add-in sends helper requests to the same endpoint as chat. In every Office app, helpers summarize a long conversation and write the status line that appears while Claude thinks. When memory is on, a helper also checks an entry before Claude saves it. Word, PowerPoint, and Outlook have further helpers of their own.

**Symptom: session IDs that match no conversation.** A chat message uses the conversation's ID as its session ID. A helper request does not. Its session ID is built from three things: the kind of helper request, the device identifier, and the date in UTC. All status-line requests from one device on one UTC day therefore share a single session ID, whichever conversation they came from.

**Symptom: no account ID or email address on requests.** This is the expected behavior. A request for a model response carries the add-in's name, a random identifier for the device, and a session ID. In third-party platform deployments it has no account ID and no email address. With a Claude account sign-in, the user's account ID is included as well.

**Symptom: short requests with none of these identifiers.** These can be the test requests that the add-in uses to learn which models and features your endpoint supports, web search and code execution among them. Test requests go out without the add-in name, device identifier, session ID, or account ID, so they cannot be grouped by those values.